Uploading the same PDF again for each new job is a step that one Claude marketplace plugin says it removes. Its listing describes a direct, lasting link to the user's library of files on pdf.net, which leaves those files "one message away" in a chat. The plugin making this claim is PDF.net, which brings PDF editing, generation and organization into Claude.